**What does a `cache_control` key sitting next to `model` and `max_tokens` do?**

*Inherited a Claude integration. I've only ever seen that key inside content blocks, so I assumed it was misplaced.*

It's in the right place. A single `cache_control` field at the top level of a Messages API request body enables automatic caching, one of two ways to turn on prompt caching. Nobody has to pick a block: the system sets the cache breakpoint, the point where the cached prefix ends, on the last cacheable block.

Check where the request is sent, though. Every platform offers automatic caching except Amazon Bedrock (`bedrock-runtime`), which answers a top-level `cache_control` with a 400 error. On that platform, use explicit cache breakpoints, the per-block markers you already know.